**Q: My Managed Agents agent connects to an MCP server with a bunch of tools, and I'm happy with the settings for nearly all of them. There's just one I want to treat differently in Terraform. What are my options?**

Use the `configs` list inside `tools.mcp_toolset` on the Anthropic Terraform provider's `anthropic_beta_agent` resource. Each entry requires `name`, the name of the MCP tool to configure, 1-128 characters long. An entry can optionally set `enabled`, a Boolean, and `permission_policy`. Either one overrides, for that tool, the matching setting in `default_config`, the toolset's default configuration for all of the server's tools.

```terraform
mcp_toolset = {
  mcp_server_name = "example-server"
  configs = [
    { name = "tool_a", enabled = false },
    { name = "tool_b", permission_policy = { always_allow = {} } },
  ]
}
```